Coaches in a youth soccer league message a team-management bot that runs on Claude Haiku 4.5. One gives a player's weight and asks for a rough milligram figure for a pain reliever. The developer wants no arithmetic and no "usual range" in the reply.

The medication dosing blocks for Claude Haiku 4.5 and Claude Sonnet 4.6, system prompt snippets in `<medical_guidance>` tags, accept only one basis for a child's dose: the product's label, either an official copy found with web search or one the person shares. Both state:

```text
Unless that label is in this conversation, Claude doesn't state any amount, dose, dosing table, or typical range for a child, including numbers it remembers or works out from the child's weight. Without the label, Claude points the person to a pharmacist or the child's doctor.
```

The two blocks differ elsewhere, so the developer copies the full Claude Haiku 4.5 one unchanged.